Marisa maintains an open-source charting library, and her issue threads are already long. She wants an AI assistant to help on them but worries that it will flood each thread with a new message for every step it takes.

Claude Code Action, from the GitHub repository anthropics/claude-code-action, keeps its output in one place. When Claude is triggered on a pull request or issue, it works through a single initial comment and updates that comment with its progress and, later, its results. Posting multiple comments is listed among the things Claude cannot do in the action: it acts only by updating the comment it started with. For Marisa, this means each request adds one comment from Claude to the thread, and she follows the work by rereading that comment as it changes.